Night after night, the same twelve items fail in a hardware store's bulk job that has Claude write shelf labels. The Go retry logic sends every failure back unchanged and logs only the word "failed".

In the Message Batches API on Claude Platform, a failed request appears in the Go SDK as an `anthropic.MessageBatchErroredResult`. The API error is nested two levels down, at `r.Error.Error`, and has `Type` and `Message` fields:

```go
switch r := result.Result.AsAny().(type) {
case anthropic.MessageBatchErroredResult:
    fmt.Printf("[%s] %s: %s\n", result.CustomID, r.Error.Error.Type, r.Error.Error.Message)
}
```

The variable `result` comes from the stream returned by `client.Messages.Batches.ResultsStreaming`. When `Type` is `"invalid_request_error"`, the request must be fixed before it is resubmitted. The retry logic should log both fields and hold back items with that type until someone has read `Message` and corrected the request.